A solar installer's quoting tool lets a Claude Managed Agents session draft system designs. The developer prints an incoming notification hoping to find the grader's verdict and the reason the agent stopped, but sees only an event type and some IDs.

That body is complete. Managed Agents webhooks, the signed POSTs Anthropic sends when a resource changes state, are thin by design. Fields such as `outcome_evaluations`, `stop_reason` and credential secrets are not included. The handler uses the ID to fetch the resource, as in this Python SDK code inside a Flask route:

```python
event = client.beta.webhooks.unwrap(
    request.get_data(as_text=True),
    headers=dict(request.headers),
)
if event.data.type == "session.status_idled":
    session = client.beta.sessions.retrieve(event.data.session_id)
```

Two cases differ. `stop_reason` is not on the session object either, so it comes from listing the session's events. After a deletion event such as `session.deleted`, nothing is left to fetch, and the event itself is final.